To see whether her new Amazon S3 bucket is ready for Claude's safety data, a developer at a genealogy-research app uploads a sample file by hand, watches it appear, and is about to call the work done.

Claude Platform has its own check. For customer-owned storage, which belongs to the Enterprise Frontier Safeguards (EFS) beta and keeps a workspace's Sealed Safety Data in a bucket in your own cloud account, the **Connect storage** dialog in the Claude Console does two jobs: it gives you the setup file, and it tests your setup. An Organization Admin gets the file and connects the bucket. After the test passes, she can use the bucket in a workspace. Selecting it for a workspace and saving counts as first use, which ties the bucket to this Anthropic organization, and she should treat that tie as permanent.